**Both Helm upgrades succeeded. Can I keep using the `kubectl port-forward` terminal I opened this morning?** *I use it to reach our self-hosted Claude Managed Agents server.*

Restart it first. On Kubernetes, anyone who reaches the server through `kubectl port-forward` has to run that command again after the charts are upgraded.

It's the last step of starting the new release. The sequence is to check `pg_stat_activity` for long-running queries or transactions, upgrade the server chart, upgrade the sandbox chart, and then restart the port-forward.

With the forward running again, move on to verification: start a session and ask the agent to run a command. If you don't reach your server through a port-forward, skip this step.